**Catching a rubric that rewards the wrong thing**

Reading a list of grading criteria does not show how those criteria behave on real outputs from a Claude-powered app. They may sound reasonable and still give high marks to the wrong responses, and the only way to find out is to inspect what the grader actually does. That means scoring a few cases (five is a typical batch) and reading each output next to its grade. This small trial is the eval's pilot.